**Troubleshooting MCP Events clients**

These entries cover the MCP Events extension as accepted in SEP-3415 (Final, created 2026-10-05). For changes made after finalization, consult the current specification. Poll delivery uses `events/poll`; push delivery uses a long-lived `events/stream` request.

**A poll returns `truncated: true` after a long pause.** Events were skipped. The cursor, the opaque position that the client sends back on each poll, fell outside the upstream system's retention window. Polling less often than `nextPollMs` is permitted, because that value is a recommendation and a client MAY be slower, for example owing to its own scheduling limits. An expired cursor is the only risk of doing so, and `truncated: true` is how the server reports it.

**Every poll response has `cursor: null`.** A server MAY do this for an event type that does not support replay. There is nothing to store, and the client sends `null` on every poll.

**Cancelling a push stream on stdio.** No connection exists to close, since the request was written to stdin and events arrive as JSON-RPC notifications on stdout. Send `notifications/cancelled` with the `id` of the `events/stream` request. Streamable HTTP works differently: the request is a POST that returns an SSE response stream, and aborting that stream cancels it, by TCP close on HTTP/1.1 or `RST_STREAM` on HTTP/2. No cancellation message is needed there.

**Tool-list or resource updates never appear on the event stream.** They are not meant to. An `events/stream` is a logical stream holding only its own subscription's `notifications/events/*` messages, and it is not a general server-to-client channel. `notifications/tools/list_changed`, `notifications/resources/updated`, progress and logging still travel by the core protocol's mechanisms.